An insurance broker's alerting script watches the plugins in its Claude Enterprise organization and pages someone when a plugin's scan result reads `credential-exposure`. After a routine SDK upgrade, the match stopped firing, and the logs show `credential_exposure` instead.

The spelling depends on a beta header. A Plugins API request that sends `anthropic-beta: ce-plugins-2026-09-01` gets `content_scan.reason` values with hyphens in place of underscores. Some releases of the SDK and the `ant` CLI send that header automatically, so moving to a release that does not send it changes the values returned. The script can handle both forms by normalizing before it compares, shown here in Python with `reason` holding the `content_scan.reason` value:

```python
if reason and reason.replace("-", "_") == "credential_exposure":
    print("alert")
```

The first check covers plugins whose `reason` is `null`.